The TLS handshake deadline for an endpoint that receives OpenTelemetry spans from the Claude API is 5 seconds per request. The endpoint also has 5 seconds to send its response headers on each request. On top of those two limits, a delivery as a whole times out after 10 seconds, and that total includes any resend of the spans.